**A few of our developers say Claude Code just won't start under our managed policy. Is there anything in OpenTelemetry that tells me why?**

Yes. On Claude Code v2.1.274 or later, look for `claude_code.managed_settings_resolved` events whose `managed_settings.trigger` is `"refused"`. Only those carry `error.type`. Its values include:

- `"helper_failed"`: a run of the policy helper failed.
- `"consent_rejected"`: the user declined the security approval dialog for server-managed settings.
- `"force_refresh_failed"`: the fetch demanded by `forceRemoteSettingsRefresh` didn't succeed.
- `"gateway_rejected"`: a Claude apps gateway returned HTTP 403 to the managed settings load.
- `"_OTHER"`: no dedicated value fits, for example a gateway settings load that failed some other way.

Interactive sessions in untrusted folders don't export the refusal.